**Allowlisting a non-official marketplace takes two steps**

For an organization's own plugin marketplace, putting its name on Claude Code's suggestion allowlist isn't sufficient. The administrator also has to state the marketplace's source in managed settings, a step that only the official Anthropic marketplace can skip. The name goes in `pluginSuggestionMarketplaces`. The source has two possible homes: an entry in `strictKnownMarketplaces`, or the entry keyed by that same name in `extraKnownMarketplaces`.